An application can end up holding JSON that is not Claude's final answer. Picture a company-research request to `claude-opus-5-6` on the Claude API that uses structured outputs (schema-shaped responses) and web search, one of the server tools. Whatever Claude wrote around the search, JSON or prose, can occupy an earlier block, while the result to parse sits in the last `text` block. The parse helpers in the Python and TypeScript SDKs always look at the first `text` block, which is why they are the wrong choice here and `client.messages.create()` is the right one.